**Opening message of a worker thread: which event?**

*Managed Agents, dynamic workflow run, dozens of threads. I want the very first thing each one received.*

Look for `agent.thread_message_received` on the thread's own stream. In Claude Managed Agents (beta), a thread is a context-isolated event stream with its own conversation history, and a dynamic workflow run spreads its work across such threads. That event carries the thread's first input, which is what the workflow first told it. Check each thread's stream separately, since the event belongs to the thread that received the input. Reading it takes no paid turn. It gives you the workflow's instruction to that thread, not the workflow's text, which the API does not return and which only the agent can print.